An online shop lets its support agent issue refunds once a staff member agrees. The first Rust draft pays out the moment the staff member clicks yes. For a custom tool (one your own code executes) in Claude Managed Agents, that is too early. When `AgentCustomToolUse` has `evaluated_permission` of `Ask`, send a `user_tool_confirmation`, store an allowed call by ID, and run it only after the server echoes `UserToolConfirmation` with a matching `tool_use_id` and a `result` of `Allow`.

With the Rust SDK's beta types, and `approved` as a `std::collections::HashMap`:

```rust
// In the match on call.evaluated_permission:
Some(Permission::Ask) => {
    let allowed = approve(&call.name, &call.input);
    confirm(&call.id, allowed).await?;
    if allowed {
        approved.insert(call.id.clone(), call);
    }
}

// In the match on the stream event:
Event::UserToolConfirmation(echo) => {
    if let (Some(call), Decision::Allow) = (approved.remove(&echo.tool_use_id), echo.result) {
        run(&call.id, &call.name, &call.input).await?;
    }
}
```

`Event`, `Permission` and `Decision` alias `BetaManagedAgentsStreamSessionEvents`, `BetaManagedAgentsAgentEvaluatedPermission` and `BetaManagedAgentsUserToolConfirmationResult`. Your `confirm` sends the decision, and `run` executes the tool and sends `user_custom_tool_result`.